**Letting a support lead try agents without code**

A developer at a furniture retailer runs Claude Managed Agents on the company's own server. The head of customer support wants to experiment with a returns assistant, but she has never installed a programming library or used a terminal. Each experiment currently means the developer runs a script for her and pastes back the output.

A self-hosted Claude Managed Agents server already has a browser interface for this, called the console. It is a webpage that the server delivers at the same address as its API, so an API at `https://cma.example.com` means a console at `https://cma.example.com/`. There she can create agents and run sessions herself, with no SDK or CLI. The same page manages environments, credential vaults, memory stores, and skills. What she sees of these depends on her role.